A finance systems analyst named Tobias wants alerts from the company's Oracle system to arrive in team chat on a schedule. His colleague wants a bot that answers with AI. Both hope someone has already built something close.

The Zoom plugin's `build-zoom-team-chat-app` skill, in Anthropic's `knowledge-work-plugins` repository, lists four Zoom sample apps besides the Chatbot Quickstart tutorial:

- **Claude Chatbot** (`zoom/zoom-chatbot-claude-sample`): an AI chatbot built with Anthropic Claude.
- **Unsplash Chatbot** (`zoom/unsplash-chatbot`): image search with a database.
- **ERP Chatbot** (`zoom/zoom-erp-chatbot-sample`): Oracle ERP with scheduled alerts.
- **Task Manager** (`zoom/task-manager-sample`): a full CRUD app, meaning one that creates, reads, updates and deletes records.

Tobias's need matches the ERP Chatbot, and his colleague's matches the Claude Chatbot. For a wider choice, the skill's `references/samples.md` file analyzes 10 official samples.